**Q: Which OpenShell gateway settings could undercut the review step in the openshell-policy reference, and does anything watch them?**

Two of them. In openshell-policy (anthropics/claude-quickstarts), which holds Claude Managed Agents sandboxes to a signed network ceiling, either a gateway-wide OpenShell policy or `proposal_approval_mode=auto` would bypass the reviewer that looks at an agent's requests for more access. The script `stack/openshell-settings.sh` sets these gateway settings. Nothing in the reference re-checks them later, so a change made at the gateway after the script has run is not picked up by any settings check. The architecture document lists the gateway's own settings among the things the design does not cover.